**More `usage.iterations` entries than models in my fallback setup**

*Only two models could have run on my Claude API request (server-side fallback beta, with a server tool enabled), yet the array is longer than two. Did the API try models I never configured?*

A longer array doesn't imply extra models. An attempt that runs server tools produces more than one entry, so the array's length isn't a reliable count of models tried. Each entry carries `type`, `model`, `input_tokens`, `output_tokens`, `cache_read_input_tokens` and `cache_creation_input_tokens`, which means you can group by `model` instead of counting rows:

```python
from collections import Counter

output_by_model = Counter()
for entry in resp["usage"]["iterations"]:
    output_by_model[entry["model"]] += entry["output_tokens"]
```

The keys of that Python counter are the models that appear in the usage record.